**Detecting refresh failures and updating secrets in running sessions**

When an OAuth refresh fails in Claude Managed Agents, a developer can investigate with `…/mcp_oauth_validate`, whose result is `valid`, `invalid` or `unknown`. Notifications arrive through the webhooks `vault_credential.archived/deleted/refresh_failed` and `vault.archived/deleted`. A new secret, or an archival, reaches live sessions because credentials get resolved again from time to time. The editable fields are the secret value, `display_name` and, for environment-variable credentials, `injection_location`; structural fields cannot be changed. Updating them is how a vault credential is rotated.